In a busy design channel on Slack, Claude chimes in more often than Aiko likes. She asks the workspace administrator to tone it down for the whole workspace, and he can't find such a control on the workspace's page.

The Claude Tag setting they want is **How Claude participates**, which determines when Claude replies to a channel's messages. It exists only on channels, which is why the workspace page doesn't have it. The administrator can change it on the design channel's page at `claude.ai/admin-settings/claude-tag`.

Aiko may also be able to change it herself. Channel members can adjust **How Claude participates** from Slack or from the channel's Configure page, unless the scope's **Channel member edits** setting is **Block**. When it is set to **Block**, members can't make the change.